Behavior seen in an agent session on the Claude API is not guaranteed to be identical elsewhere. On Amazon Bedrock, Claude Platform on AWS and Claude Models on Google Cloud (Anthropic managed), certain features and aspects of session behavior are different. Those three platforms do offer the same product in beta alongside the Claude API, namely Anthropic's pre-built agent harness, Claude Managed Agents.